# Troubleshooting: live sections of a Claude Code artifact are empty

**Symptom.** An artifact (a web page that Claude Code published to claude.ai) loads, but the sections that should pull data through MCP connectors show nothing. Connector calls need a Pro, Max, Ultra, Team, or Enterprise plan and Claude Code v2.1.209 or later.

Start by finding out who sees the empty sections.

**Someone using a public link.** Connector calls don't run for a person who opens the public link without signing in to claude.ai, or who opens it from outside your organization. That person gets the page without its live sections.

**One viewer inside your organization.** Two causes belong to the viewer:

1. The connector isn't connected on their account. They add it at claude.ai/customize/connectors and then reload the page.
2. They declined when claude.ai asked for permission. The denial holds for the rest of that page load, and a reload brings the permission ask back.

**Viewers across the organization.** Connector calls may be turned off for the whole organization. The setting is the **Enable artifact connectors** toggle in admin settings, and an Owner controls it.

**Everyone, including you as the publisher.** The page may be calling tool names that the connector doesn't expose. A gateway-style connector can cause this: it exposes only a few tools of its own, while the page names the individual tools behind it. The affected sections stay empty for every viewer. Ask Claude to fix the tool names the page calls and to publish it again.